**Prompt verdict timeout (ms)** is the Inference hooks setting that limits how long Anthropic waits for a prompt verdict from an organization's AI security server, the server that returns allow or deny before Claude processes a request. It accepts 1 to 10,000ms and defaults to 5,000ms. The field sits under the **Check prompts and tool calls** switch, or under **Failure handling** when the page doesn't show that switch. The budget spans the entire exchange, and a late verdict counts as an unreachable server. Choose the lowest value the server can reliably meet. Inference hooks are available only to Claude Enterprise organizations.